**Install and load errors after a clean check**

A Claude Code plugin can fail at install time or load time even though its marketplace came through validation with no errors. Fetching is a typical point of failure: the entry's `source` may be well formed and Claude Code may still be unable to retrieve the plugin from it. For a maintainer, this means installing and loading a plugin can reveal problems that the earlier check missed. The check with this limit is the `claude plugin validate` command.